**Q: How do `medium`, `high` and `xhigh` split up on Claude Opus 4.7? Part of our product digs through a knowledge base, and the rest is routine.**

Give the knowledge-base part `xhigh`. On Claude Opus 4.7, that effort level is the recommended starting point for exploratory tasks such as knowledge-base search, detailed web search and repeated tool calling, along with coding and agentic work. Budget for it, since token usage is meaningfully higher than at `high`.

For advanced work that still has to watch consumption, `high` is often the best balance of quality and token efficiency, and it is the API default. For the average workflow where you want good results at lower cost, choose `medium`. Set each level with `output_config.effort` in the Messages API.